**I attached a memory store as `read_only`, so the agent can't change those files in my self-hosted sandbox, yes?**

It can still change them locally. In a Claude Managed Agents self-hosted sandbox, `read_only` protects the store from upload: local edits aren't sent to the store that Anthropic hosts. The working copy under `/mnt/memory/` isn't protected from modification, and `bash` can alter it.

Such an edit affects the rest of the session. Later tool calls in that session read the changed copy until the store next changes that memory. So an agent can work from content that differs from the hosted store. If that is unacceptable, disable `bash` or mount the path read-only.